# What your application does and what the API does in a paused turn

Resumable Messages is a beta feature of the Claude API (header `resumption-2026-10-08`) that spreads one assistant turn over several requests. When the SDK's automatic resuming is not in use, the work divides between two parties.

**The application runs the turn.** It enables the feature on the first request, then sends each paused response's token back in a new request until the turn ends.

**The API sorts the output.** A paused response reports three things separately:

| Field | Holds | What the application does with it |
|---|---|---|
| `content` | Complete blocks | Sends them back |
| `stop_details.resumption` | `{"type": "available", "token": "..."}` | Sends the token back |
| `incomplete_content` | Unfinished output | Treats it as information and keeps its items out of `messages` |

**The application keeps the transcript.** All complete blocks of the turn go into a single `assistant` message, the last entry in `messages`. A second or third pause extends that message and never starts another one. A pause can also come before any block has completed, and then `messages` is resent untouched.

**The API finishes interrupted blocks.** Suppose `max_tokens` cuts a `text` block, and the response lists `{"type": "incomplete_text", "text": "An ind", "citations": null}`. When that block completes in a later request, it shows up in `content` with everything it produced in every request, starting from "An ind". The application never joins two parts of a block.

Handing the loop to the SDK moves the resuming work, but it leaves some duties in place. Credentials, the rules of a cloud platform and the client timeout still need checking.